**List Code Artifacts: top-level response fields**

List Code Artifacts (`GET /v1/compliance/apps/code/artifacts`) in Anthropic's Compliance API answers a successful call with status 200 and a JSON object that has three fields at the top level. `data` is an array of Artifact objects, the current page of results. `has_more` is a boolean that reports whether `next_page` is set. `next_page` is a pagination token, a string or null, used to fetch the following page. `has_more` can be true even when the following page turns out to be empty.